Accepting the Enterprise Frontier Safeguards (EFS) and Enterprise Data Controls terms turns on the Compliance API for a linked Claude Console organization, meaning one that sits beneath a Claude Enterprise parent organization. Its activity starts being recorded, and it cannot switch the API off itself. Nothing changes for the parent or for the sibling organizations. Should the parent enable the Compliance API later, a key for the parent can read this organization's activities, earlier ones included.